**Naming a Managed Agents vault**

Every vault created through the Claude API needs a name that people can read, between 1 and 255 characters long, so an empty string falls below the minimum. A vault is the Managed Agents beta resource that keeps credentials for agents to use in sessions. The name, for example `"Example vault"`, goes in the body of the `POST /v1/vaults` request as the string parameter `display_name`, which is the one body parameter that is not optional.